A bike-rental company's chatbot sends the same instructions with every request: rental rules, station list, and tone guidance, about 1,500 tokens in all. On Claude Haiku 4.5 that was too short to be reused between requests, so the developer padded the prompt with filler text to push it over the threshold.

The feature involved is prompt caching in the Claude API, which a request turns on by setting `cache_control`. Claude Haiku 4.5 required at least 4,096 tokens before a prompt could be cached. Claude Haiku 5.5 lowers the minimum cacheable prompt length to 512 tokens. A prompt that falls between the two numbers and sets `cache_control` is cached on Claude Haiku 5.5. At roughly 1,500 tokens, the chatbot's instructions qualify on their own, so the developer can delete the filler and keep `cache_control` in place.